# Writing your own retry decision for the Claude API without an SDK

Code that calls the Claude API over plain HTTP must follow the `x-should-retry` and `retry-after` headers itself, with backoff and a retry limit. The Python function below covers four statuses. It receives the status, the response headers with lowercase names, and the parsed JSON error body.

```python
def next_step(status, headers, body):
    error_type = body["error"]["type"]
    if headers.get("x-should-retry") == "false":
        return "stop"
    if error_type == "timeout_error":
        return "switch to streaming"
    if status == 409:
        return "resolve conflict, then retry"
    if status in (500, 529):
        return "retry later"
    return "handle elsewhere"
```

**The header test runs first.** A 500 `api_error` is an unexpected fault inside Anthropic's systems, and it shouldn't be resent when `x-should-retry` is `false`. If 500s persist, contact support and quote the request ID, found in the body's `request_id` field.

**The type test precedes the status tests.** A `timeout_error` normally arrives as a 504, for a request that timed out during processing, but it also comes with other statuses. One case is a 500 sent when the server's time limit passes before the response begins. For a long-running Messages API request, the remedy is the streaming Messages API.

**A 409 needs work before the resend.** The `conflict_error` type reports a clash with a resource's current state, such as a concurrent modification or a supposedly unique value that is already in use. The caller settles that and then retries.

**A 529 needs patience.** An `overloaded_error` is temporary. High traffic across all users can cause it, and so can the API being unable to compile your JSON output schema right now. The caller of this function applies the wait and counts attempts against its limit.